The side panel of a browser extension for comparing products is narrow. To show what Claude is considering, the developer takes each reasoning summary and makes a second model call to shorten it into a label, which adds delay.

Thinking titles in the Claude Messages API remove that second call. They are requested through `display`, the field that sets which text thinking blocks hold:

```json
"thinking": {"type": "adaptive", "display": "titles"}
```

This value is in beta and needs the header `thinking-display-titles-2026-12-01`. Reasoning blocks hold zero or more titles if the response is streamed, so the extension should stream and cope with a block that has none or several. A progress update block holds at most one title. When Claude skips thinking, no block arrives, so the panel also needs a state with no label.